**Q: So `/regulatory-legal:comments` in claude-for-legal is a tracker, and it won't write the letter or follow the rule afterwards. Is that a fair reading?**

It is. The regulatory-legal plugin's `comments` skill lists three things it does not do. It does not draft the comment letter, which it calls a separate attorney task. It does not make the filing decision either: the skill tracks the decision and the attorney makes it. Monitoring post-comment activity is also outside its scope, because the tracker's job is done once a decision is filed.

To keep following the rulemaking after that point, use the plugin's feed-watching skill:

```
/regulatory-legal:reg-feed-watcher
```